One of the events that an application can send to a Claude Managed Agents session, `user.define_outcome`, begins a rubric-graded iterate loop. In that loop the session iterates on its work and the work is graded against a rubric. The event goes to `POST /v1/sessions/{id}/events`, the same endpoint that receives `user.message` and the other events used to steer a session.